Anthropic keeps some information from Claude's age verification and does not store other parts. It doesn't store the user's ID or image. It does keep the result of the check and details about it, and those details can include the method used, such as facial age estimation, ID verification or Yoti's Digital ID app.